Temporary Ban is level 3 of the four enforcement levels in the Code of Conduct of anthropics/claude-code-playground. It applies to a serious violation of community standards, including sustained inappropriate behavior. The person is banned from any sort of interaction or public communication with the community for a specified period of time. During that period no public or private interaction with the people involved is allowed, including unsolicited interaction with those enforcing the Code of Conduct. Violating these terms may lead to a permanent ban.